While tidying an old project, a university lab's systems administrator finds an environment ID in a configuration file. She wants to know how old the environment is, when it last changed, and whether someone has already retired it.

Three read-only attributes of the `anthropic_beta_environment` data source, in the Anthropic Terraform provider (public beta), answer those questions. `created_at` records when the environment was created, `updated_at` when it was last updated, and `archived_at` when it was archived. All three are Strings holding RFC 3339 timestamps. `archived_at` is null if the environment is not archived, so comparing it with null tells her its status.

```hcl
variable "environment_id" {
  type = string
}

data "anthropic_beta_environment" "old" {
  environment_id = var.environment_id
}

output "is_archived" {
  value = data.anthropic_beta_environment.old.archived_at != null
}
```